The executive director of a small food-access nonprofit hears from a board member that adding AI would let them serve many more people almost overnight. He wants a grounded view before agreeing. Laura Liibbe, senior director of product at the National Domestic Workers Alliance (NDWA), which built the AI support tool Ask Aya on Claude, addressed this in a conversation with Anthropic. She said scaling impact work can look easy, "like you just use AI to solve the problem." What is much harder, she said, is building a durable digital product that is embedded in an organization, connected to the rest of a human-centered ecosystem, and verifiably providing accurate and helpful information. Liibbe described that as a deep process with four ingredients: human capacity, subject matter expertise, trust, and real internal processes built in. The director can bring that list to the board.